**Three rejections that come from the providers**

Clean syntax does not settle three questions about an agent's web tools. May Anthropic's crawler access each allowed site? Does the search provider support the chosen country? Is the time zone a valid IANA name? Claude Managed Agents, used with the `managed-agents-2026-04-01` beta header, rejects the request if any answer is no. An unsupported country yields a message ending in `user_location.country: not a country the search provider supports`. The fields under examination on the `web_search` and `web_fetch` entries are `allowed_domains`, `user_location.country` and `user_location.timezone`.